On Monday, a DevOps engineer named Ravi finds that his nonprofit's trace collector is switched off for Claude API deliveries. Everyone on his small team says they didn't touch it.

They may all be right. In the Claude API's beta Telemetry Destinations, each destination (an OpenTelemetry destination registered for an organization) has a state that says whether it receives deliveries:

```
BetaTelemetryDestinationState = BetaTelemetryDestinationStateEnabled or BetaTelemetryDestinationStateDisabled
```

A caller can set either state, enabled or disabled. The API also disables an enabled destination on its own in some cases. Ravi can retrieve the destination and read the `reason` of the disabled state, which says whether a caller or the API disabled it and, when the API did, why. The OpenTelemetry export guide explains when the API disables a destination.